More than about 10 packages in a scan is the threshold at which Claude should offer a dashboard after an open source license check, and a user's request prompts the offer at any size. Such a dashboard would count packages across six license families, namely permissive, weak copyleft, strong copyleft, AGPL, proprietary and unknown. It would also show how risk is distributed and list findings in a table with severity and package version. The rule belongs to `/ip-legal:oss-review` in the ip-legal plugin of Anthropic's claude-for-legal repository.